**Turning on egress restrictions for the MCP tunnel pod (Anthropic Helm chart). Does the tunnel edge belong in the same list as my MCP servers?**

No, they are separate settings. After you set `networkPolicy.egress.enabled: true`, fill `networkPolicy.egress.mcpServers` with pod label selectors or CIDR ranges that cover your upstream MCP servers, the ones the proxy routes to. Traffic from cloudflared out to the tunnel edge is allowed through its own value, `networkPolicy.egress.cloudflaredEgressCIDRs`.

Egress restriction is an additional step that you opt into. The inbound direction is handled already: the chart denies ingress to the proxy pod by default, through `networkPolicy.ingress.enabled: true`. MCP tunnels on Claude Platform are in research preview.